**Comparing the outbound and inbound paths in the Zoom plugin's distributed meeting design**

The distributed meeting reference of the partner-built Zoom plugin (anthropics/knowledge-work-plugins) treats calls made to Zoom differently from webhooks received from Zoom.

| Concern | Outbound commands | Inbound webhooks |
|---|---|---|
| Entry point | API Gateway, then Meeting Command Service | Webhook Ingress |
| Components | Idempotency store (Redis/Postgres), token broker, Zoom REST API, outbox/event bus | Signature verification and URL validation, queue (Kafka/SQS/Rabbit), projection workers, meeting state store |
| Duplicate control | Idempotency key supplied by the caller on each create request | Stable event key |
| Credential | Bearer token from the broker | HMAC signature using a secret |

Outbound, the `createMeetingCommand` example posts to `https://api.zoom.us/v2/users/{hostUserId}/meetings`, naming the host explicitly for S2S (server-to-server). Its JSON body contains `topic`, `type: 2`, `start_time` and `duration`. Token isolation is handled by a central broker with a distributed lock, either Redis or a Postgres advisory lock.

Inbound, the `verifyWebhook` example computes HMAC-SHA256 over `v0:${ts}:${rawBody}`, puts `v0=` in front of the hex digest, and matches the result against `x-zm-signature`. The `ts` value comes from `x-zm-request-timestamp`, and a gap of more than 300 seconds from the present causes rejection, to reduce replay risk.

The stable key in the `projectEvent` example joins the event name, `event_ts` and the meeting object's `uuid` or `id`, and each entry is stored for 86400 seconds. An event whose `event_ts` precedes the saved `lastEventTs` is marked stale and skipped.

Alongside both paths, the topology lists Recovery Services: a retry worker, a reconciliation poller (REST pull) and a dead letter reprocessor.